"Parse before state check" is a state-ordering gap defined in the early reachability audit of the attack-surface-analysis skill, part of the Claude Security plugin for Claude Code. In this shape a state guard exists, but the message body is parsed, decompressed, or verified before the guard runs. The consequence is that everything the parser touches is early-reachable, meaning it executes before the state that should gate it, even though the message is eventually rejected.